One name, one plugin: a marketplace on Claude Platform normally allows no more than that. The Plugins API turns this into a test for a create whose result you never learned. Repeat the request and read what comes back, since a plugin stored by the first attempt would normally occupy the name. No comparison of versions is needed to start. This resend is the stored-upload check for Create a plugin, whereas Create a version begins by listing versions.